The signature of `summarize_document()`, the Python function that Anthropic uses to demonstrate legal summarization on the Claude API, has two required arguments and two defaults:

```python
def summarize_document(
    text, details_to_extract, model="claude-opus-5-6", max_tokens=16000
):
```

`text` is the document as a string, and `details_to_extract` is the list of points to cover. After calling the API, the function returns the text of the first block in `response.content` that has the `type` value `"text"`:

```python
return next(block.text for block in response.content if block.type == "text")
```